# Code review: environment variables for Claude Code on Amazon Bedrock behind a corporate proxy

A teammate's Claude Code reaches Amazon Bedrock through a gateway and a TLS-inspecting proxy. After hitting a certificate error and a content-type error, they proposed these settings:

```bash
export NODE_TLS_REJECT_UNAUTHORIZED=0
export CLAUDE_CODE_DISABLE_BEDROCK_CONTENT_TYPE_GUARD=1
```

**Line 1: remove it.** `NODE_TLS_REJECT_UNAUTHORIZED=0` turns off certificate validation entirely. The certificate error they saw said to set `NODE_EXTRA_CA_CERTS`, and they are behind a TLS-inspecting proxy, which is the case that variable covers. The same advice holds for a private certificate authority (CA). Export the organization's CA bundle and give Claude Code its path:

```bash
export NODE_EXTRA_CA_CERTS=/path/to/ca-bundle.pem
```

Certificate setup matters for more than model calls. On Bedrock, Claude Code sends its own requests to AWS, including the STS and SSO role-credential calls, model discovery, and the setup wizard's checks. All of them depend on the same certificate configuration.

**Line 2: acceptable only while the gateway is being fixed.** The error being silenced begins `Bedrock streaming response has content-type "text/event-stream"; expected "application/vnd.amazon.eventstream"`. Bedrock's streaming format is `application/vnd.amazon.eventstream`, and Claude Code refuses, with no retry, a successful stream labeled as anything else. The mismatch shows that a gateway or proxy on the path is changing the body or the `Content-Type` header.

Setting the variable suppresses the check and leaves the cause in place. Claude Code does not decode a binary body that arrives under a rewritten header, so those requests drop to a slower non-streaming path. Ask the gateway's operators to pass the `InvokeModelWithResponseStream` body and its `Content-Type` header through unmodified, and delete this line once they have.